Rashid manages several kinds of agents and finds that one fixed rule file is too tight for some and too loose for others. Before writing his own per-session logic, he asks whether a worked example exists. It does: `openshell-policy/`, the directory next to the NVIDIA OpenShell demo in claude-quickstarts (`../openshell-policy/` from the demo's folder).

That directory is a policy hook, the kind of program the OpenShell demo's `on-work.sh` calls when `ON_WORK_HOOK` is set, so that each session's policy is decided rather than copied from one `policy.yaml`. It grows, promotes and shrinks the policy of each kind of agent while keeping it inside a signed ceiling. Every change is decided by `openshell-prover`, the OpenShell tool that checks that one policy allows nothing a boundary policy does not.